When an npm-distributed Model Context Protocol (MCP) server is rejected by the MCP Registry (currently in preview) with "Registry validation failed for package", the thing to inspect is the package's ownership-verification marker. For npm, that marker lives in `package.json` and has to hold the same value as `name` in the server's `server.json` metadata file. The property is called `mcpName`. A matching pair looks like this, with the `server.json` line first and the `package.json` line second:

```text
"name": "io.github.my-username/weather"
"mcpName": "io.github.my-username/weather"
```